Exporting `ANTHROPIC_API_KEY` is the entire setup in Anthropic's cURL examples for the Claude API. The command stores the key in an environment variable of the shell, with the placeholder replaced by a real key:

```bash
export ANTHROPIC_API_KEY="your-api-key"
```

After that, no request spells out the key itself. Each `curl` command fills its `x-api-key` header from the variable by including this option:

```bash
-H "x-api-key: $ANTHROPIC_API_KEY"
```